**Code Mode in Claude Code 2.1.331**

Code Mode received two changes in Claude Code 2.1.331, a release of Anthropic's agentic coding tool. Terminal sessions gained Code Mode support on four platforms: Amazon Bedrock, Google Cloud's Agent Platform, Microsoft Foundry and Claude Platform on AWS. The release also improved Code Mode's tool search, which now shows more of the description of an MCP (Model Context Protocol) tool, including the tool's limits, formats and defaults.